For a quick log line about a Claude API error status, the text of `err.Error()` in the Anthropic Go SDK supplies the status code and any request ID. Deeper debugging needs the typed error, which offers the request ID as its own field and can serialize the HTTP request (`DumpRequest(true)`) and response (`DumpResponse(true)`). Getting from the generic `err` to that `*anthropic.Error` is done with the `errors.As` pattern.

```go
// err was returned by client.Messages.New() and is not nil
fmt.Println(err.Error())

var apierr *anthropic.Error
if errors.As(err, &apierr) {
	fmt.Println(apierr.RequestID)
	fmt.Println(string(apierr.DumpResponse(true)))
}
```